**Worked example: adding a plugin to a large Claude Tag Bundle**

An administrator uses the Claude Tag API (beta, Claude Enterprise organizations only) to manage a Bundle, the object that gives Claude Tag instructions and access such as plugins. Get Bundle Plugins returns 230 IDs. Update Bundle Plugins takes a `plugin_ids` list that replaces the stored one.

*Attempt 1: all 230 IDs plus one new ID.* The request adds a plugin and holds 231 distinct IDs. An adding request is capped at 200 distinct IDs, so the API returns `400` with `plugin_limit_exceeded`.

*Attempt 2: the 230 IDs unchanged, or cut to 215 with nothing new.* Neither request hits the cap, because a list longer than 200 can be returned as it is or shortened.

*Attempt 3: 199 existing IDs plus the new one.* The total is exactly 200, which is within the limit. This request removes 31 plugins and adds one.

Attempt 3 still depends on the organization. Some Claude organizations are restricted from adding repositories, plugins, credentials, or domain entries through the API. If this one isn't enabled to run Claude's sessions in the cloud, the request can return `403` with `remote_sessions_not_enabled`. A restricted request that mixes adding and removing is refused whole, so the 31 plugins would stay in the Bundle. The same organization is allowed to send a remove-only request, but it might be unable to restore those plugins afterward.

A second limit of 200 applies at load time. A Claude Tag session loads at most 200 plugins in total across all of its Bundles, and then loads no more. If a session uses this 200-plugin Bundle together with another Bundle that holds 20 different plugins, it won't load all 220.